**Decision guide: Claude Desktop or the terminal for starting with Claude Code**

Claude Code can be opened inside the Claude Desktop app or installed as a terminal program. Desktop is the recommended way to begin.

*Choose Claude Desktop if you have a paid plan and want the fewest steps.* Download the app, sign in with that plan, and open the "Code" tab. Claude Code is included in Claude Desktop, so there is nothing more to install, and it uses the account you just signed in with. To work on a repository, start a new session in the "Code" tab and pick the repository's folder.

*Choose the terminal if that is where you want to work.* Paste the install command that matches your machine:

| Setup | Command |
| --- | --- |
| macOS, Linux, WSL | `curl -fsSL https://claude.ai/install.sh \| bash` |
| Windows PowerShell | `irm https://claude.ai/install.ps1 \| iex` |
| Homebrew | `brew install --cask claude-code` |

Confirm the result with `claude --version`. The terminal has its own sign-in step, which depends on how your organization provisioned access. On a paid Claude plan, run `claude`, enter `/login`, and approve the request in your browser, completing SSO if prompted. Most organizations use this path by default, so try it first, or ask your administrator, if you don't know which method is yours. Then start Claude Code from inside the repository:

```
cd path/to/your/project
claude
```

Neither route involves uploading or attaching files, because Claude Code reads your files on demand.